One teammate applies the Terraform file for an Enterprise Frontier Safeguards (beta) Amazon S3 bucket with a custom expiry for Safety Case files and team responses. Later, a second teammate applies it again without passing the number. The expiry is now the default of 2,555 days, and a new number also applies to files already in the bucket. The fix is for every apply, by anyone, to include `review_expiry_days`.